**Diff between `AnthropicReadOnlyAccess` and `AnthropicInferenceAccess` on Claude Platform on AWS?**

The difference is five actions. `AnthropicReadOnlyAccess` grants `Get*`, `List*` and `CallWithBearerToken` (API key authentication). `AnthropicInferenceAccess` keeps all three and adds `CreateInference`, `CreateBatchInference`, `CancelBatchInference`, `DeleteBatchInference` and `CountTokens`. Those additions make it the narrowest AWS managed policy that can run inference, in both synchronous and batch form.

Moving from one to the other removes no read access. The `Get*` and `List*` wildcards come along, so a principal with the inference policy can read all content in every workspace, such as file contents and batch results. If that is more than the caller should see, use a custom policy that lists only the actions it needs.